**Q: Can't find anything called "security center" in the Claude menus. Where is it?**

Look for "Security posture" instead, which is the item you select to reach the security center in Claude Enterprise. It takes two steps:

1. In Claude, open your account menu and choose "Organization settings."
2. Select "Security posture."

The page that opens compares your organization's Claude settings with Anthropic's recommended configuration across chats, Claude Cowork, and Claude Code. Access is limited: Owners and the Primary Owner can open it, and so can users whose custom role includes Security posture access. Some organizations, including HIPAA-ready ones, can't grant that access through custom roles.